**Less process enforcement for leaders and admins**

Leaders and admins can shift their time away from enforcing processes and toward improving them, Anthropic says, once the context their team shares is carried into each interaction where it matters. Claude, in that account, ends up as an expert across functions. The way a team gets there is by building and sharing plugins in Cowork, which are packages of skills, connectors, slash commands, and sub-agents that tailor Claude to a role, team, and company.